**Thanking each donor with the details of their gift**

A nonprofit that wants every thank-you letter to state how much a donor gave, when, and for what purpose can hand Claude the current year's gift records. Claude drafts the letters with those three details and follows up with a list of letters that deserve closer attention, which is where the user's reading should start. This is a task of `/donor-and-funder-relations`, a fundraising skill in Claude for Nonprofits that is used in Claude Cowork.